**Q: If a defender could only focus on one thing for securing AI systems, what does Uber's security chief rank highest?**

Real-time detection and intervention. Philip Martin, Uber's Chief Information Security Officer, called it "number one" in an interview that Anthropic published on October 13, 2026. He meant getting as close as possible to the human who is entering a prompt in a harness, so that defenders can warn that person. He gave two sample warnings. One was "You probably don't want to do that." The other was "The tool this model is about to call, the place it's about to connect to, is probably not something you want to happen."